**One number for an internal runbook: Claude Platform on AWS**

*Writing up our EFS setup. Retention for the encrypted safety data, and measured from when?*

Up to 28 days, measured from when you send the request. That is the retention period for Sealed Safety Data under Enterprise Frontier Safeguards (EFS) on Claude Platform on AWS. Two details are worth adding to the runbook entry. First, name the data category, because the 28-day figure is for Sealed Safety Data: prompts, responses, and model reasoning, encrypted in Anthropic's format and unreadable by your team even in storage you own. Second, note that EFS is in beta and is available under your agreement with Anthropic.